A research agent compiles a market report on electric bicycles over several evenings. Every evening the developer types a recap by hand: which brands are done, which figures were doubtful, what comes next.

The memory tool on Claude Platform takes over that recap. It is available on all Claude 4 and later models, such as `claude-opus-5-6`. Once the tool is enabled, Claude automatically looks in its memory directory before it starts a task. During the work it saves what it learns in files under `/memories`, and in later conversations it reads them back and carries on.

```python
message = client.messages.create(
    model="claude-opus-5-6",
    max_tokens=2048,
    messages=[{"role": "user", "content": "Continue the e-bike report."}],
    tools=[{"type": "memory_20250818", "name": "memory"}],
)
```

This Python SDK request is half of the setup. The application must also run each requested file operation and serve the same store on later evenings.